# Worked example: reading the console of a specific tab

Suppose several tabs are open during a session that uses the `browser` toolset of the Claude beta Messages API, and the console output of a tab other than the active one is needed.

**Find the tab.** The `list_tabs` tool, whose input type is `BetaBrowserListTabsInput`, gives the tab_id, title and URL of all open tabs. The title or URL identifies the right tab, and its tab_id goes into the next call.

**Read its console.** The input of `read_console` is `BetaBrowserReadConsoleInput`, which has a single field, `tab_id`. In this block the `id` and `tab_id` values are placeholders.

```json
{
  "type": "tool_use",
  "id": "example_id_1",
  "name": "read_console",
  "toolset_name": "browser",
  "input": { "tab_id": "TAB_ID" }
}
```

The `tab_id` field is an optional string or null. Omitting it makes the tool act on the active tab, so this example names the tab explicitly.

**Interpret the output.** `read_console` returns log entries, errors and warnings, one line per entry. It covers what accumulated since the driver attached to the tab and since the last read. If the tab existed before the attach, an empty result does not show that the tab had no traffic.

**Check who made the call.** The block above leaves out `caller`, an optional field of type `BetaToolUseCaller`. When present, it tells whether the model invoked the tool directly or a server tool did so on the model's behalf.